Marketplace and plugin limits for claude.ai chat and Cowork are as follows. You can add up to 25 plugin marketplaces yourself, counted for your account in each organization. A single plugin can contain up to 5,000 files and 200 MB, and **Upload plugin** accepts files no larger than 200 MB. Claude Code has no account limits, and its installs are per machine.